**"Claude is unavailable for this document": is the add-in broken?**

*I got that in PowerPoint, and yesterday an attachment came back as "Restricted by your organization's access policy and not uploaded". Is something down?*

Both messages come from sensitivity label blocking, an Enterprise plan feature that keeps Claude from reading content with Microsoft Purview labels your organization chose. In Claude for Excel, PowerPoint, and Word, "Claude is unavailable for this document" tells you that the open document has a blocked label, so use a different document or ask your admin. "Restricted by your organization's access policy and not uploaded" concerns a file you attached: either it has a blocked label or its label cannot be read. Attach a different file.